Sensitive actions in a Claude Console organization, such as inviting members, were closed to API keys by default on January 7, 2027. An access token is the credential to use for them. So that existing scripts would keep working, Anthropic turned on a setting that lets API keys perform sensitive actions for most organizations whose keys had recently done so. An admin should check that setting, because it also lets API keys manage admins.